The upgrade ticket at a car-sharing company reads "swap the model name." Its job that summarizes damage reports runs on Claude Opus 4.5 and ends each Messages API request with an `assistant` message holding an opening brace, which nudges Claude into JSON. That final developer-written message is a prefill.

Changing the name alone breaks the job. The recommended replacements for Claude Opus 4.5 and Claude Sonnet 4.5 refuse prefills, so the trailing `assistant` message must go and `messages` must end on a `user` message. The substitute depends on what the reply needs:

- JSON matching a schema, as in this job: structured outputs.
- Some other format: describe it in the system prompt.
- No preamble: ask for a direct answer in the system prompt.
- A continuation, fewer refusals or a consistent role: the "Migrating away from prefilled responses" section of the Prompting best practices page.